Service account keys and personal keys count as Admin API credentials on Claude Platform under one condition: the key is scoped to the organization. The Admin API is the programmatic way to manage members, workspaces, invites and API keys. Such a key has the permissions of its linked account, so that account determines what the key can do. It is sent in the `x-api-key` header or the `authorization: Bearer` header. The service-account, federation-issuer and federation-rule endpoints don't accept it, since they take only an `org:admin` access token.